`Anthropic::SystemMessageParam::Content` is the constant for the content of a system message in v2 of the Claude API Ruby SDK (API version `2026-10-21`). Its beta equivalent is `Anthropic::Beta::BetaSystemMessageParam::Content`. The beta system message class also took over the `ClearAt` constant: `BetaMessageParam::ClearAt` was removed, and `Anthropic::Beta::BetaSystemMessageParam::ClearAt` replaces it. The `Role` enum modules did not go away.